A software developer has been invited to her company's Claude Team organization. She has months of work in a personal Claude account and is about to download it all, expecting to upload it on the company side.

An export isn't needed for this. Someone joining a Claude Team or Enterprise organization can bring much of their work straight into the organization's workspace. Two limits apply. First, not everything moves. Second, the move is possible only when the personal account and the organization use the same email address.

So she should compare the two addresses. If her personal account was registered with her work email and the organization uses that address for her too, she qualifies. If the personal account is under a separate private address, she can't bring the work over this way.